**Statelessness and the bash tool session**

Statelessness is a property of the Claude API that shapes how the bash tool (`bash_20250124`) is implemented. Nothing about the shell session in which Claude's commands run travels from one request to the next. The session is therefore the application's to manage, and three decisions fall to the developer's code: when the bash session starts, how long it lives, and when it gets restarted.